# rbac_group_id, rbac_group_name and user_id on project rows

`rbac_group_id`, `rbac_group_name` and `user_id` are optional fields on rows from the Claude API's Get Chat Project Usage endpoint, even though its sample response shows all three. `rbac_group_id`, the tagged identifier of an RBAC (role-based access control) group, is present only when the request grouped by `rbac_group_id`. `rbac_group_name` accompanies it when name resolution is available, and is null if the group was deleted or its name could not be resolved. `user_id` is present only when the request grouped by `user_id`. The endpoint needs a Claude Enterprise plan and a `read:analytics` key.